`issue.create`, `webhook.post`, `calendar.create_event` and `crm.create_note` are four template schemas for mocked connectors in Anthropic's launch-your-agent Claude Code skill. `issue.create` requires `title` and `description_markdown`, and its priority is urgent, high, medium or low. `webhook.post` requires `url` and `json_body`, with a method of POST, PUT or PATCH that defaults to POST:

```jsonc
// webhook.post  (the founder's own backend)
{"type":"object","required":["url","json_body"],"properties":{
  "url":{"type":"string"},
  "method":{"type":"string","enum":["POST","PUT","PATCH"],"default":"POST"},
  "headers":{"type":"object","additionalProperties":{"type":"string"}},
  "json_body":{"type":"object"}}}
```

`calendar.create_event` requires `title`, `start_iso` and `end_iso` (ISO 8601 with timezone). `crm.create_note` requires `entity` and `note_markdown`.